**Briefing: Anthropic's webinar on building with Claude Opus 4.7**

**What it is.** Anthropic offers a webinar titled "Building Products on Claude Opus 4.7 — A Customer Success Story with Solve Intelligence and Blitzy." It is available on demand.

**Who speaks.** Founders and product leaders from two companies, Solve Intelligence and Blitzy, appear together with a member of Anthropic's Applied AI team. The featured speakers are:

- Marius Buleandra, of the Applied AI team at Anthropic, who is also a former YC founder
- Sanj Ahilan, co-founder and Chief Research Officer at Solve Intelligence
- Sid Pardeshi, co-founder and CTO at Blitzy

**What it is about.** The session gives an inside look at how the two companies use Claude to power AI experiences in their own products. Their work spans two domains, which Anthropic calls frontier domains. One is intellectual property, and the other is the full software development lifecycle.

**Who it is for.** Anthropic names two audiences. The first is people who are still evaluating Claude for their product, and the second is people who are already building on it. For both groups, the webinar offers practitioner-level insights, meaning insights that come directly from people who do the work. Solve Intelligence and Blitzy both run Claude in production, and Anthropic describes the speakers from those teams as practitioners who have gone deep on it there.